"Just tell me what caused it," says an operations director, tired of a defect that has held up shipments. He would take a firm answer over a list of possibilities, even at some risk of it being wrong.

The root-cause-capa skill in Anthropic's Claude for Manufacturing plugin takes the opposite view. Its reference on candidates and the 8D argues that a confident wrong root cause is worse than a ranked list "because it closes the investigation." The sequence it describes is this: everyone stops looking, a corrective action is implemented against the wrong mechanism, that action fails, and the problem comes back. That next occurrence is now a recurrence after a closed CAPA (corrective and preventive action), which the reference calls "the most serious finding in the vocabulary." This is why the skill has Claude return ranked candidates with their evidence.